Ingrid cloned the repository of an official Model Context Protocol (MCP) extension and wanted to tell from the files how mature the specification was.

In official MCP extension repositories, the directory holding an extension's specification shows its lifecycle stage:

```
specification/experimental/
specification/beta/
specification/stable/
specification/archived/
```

The first three match the Experimental, Beta and Stable stages. Extensions that were promoted to the core specification, or that have ended, move to `specification/archived/`, so an archived extension is not necessarily an abandoned one. There is a caveat: repositories that predate the lifecycle are still moving to this layout. For an extension's current stage, Ingrid should rely on the tables of the MCP Extensions Overview page at `https://modelcontextprotocol.io/extensions/overview`.